**Q: I'm new to product metrics. What does the metrics-review skill mean by "L1 metrics"?**

L1 metrics are health indicators. The metrics-review skill, part of the product-management plugin in Anthropic's knowledge-work-plugins GitHub repository, defines them as the 5-7 metrics that together paint a complete picture of product health. They map to the key stages of the user lifecycle: acquisition, activation, engagement, retention, monetization and satisfaction. In the skill's hierarchy, L1 sits below the North Star metric, which is the single metric that best captures the core value the product delivers to users. It sits above the L2 diagnostic metrics, which are used to investigate why an L1 metric changed.